`callAgent` in the TypeScript email-agent demo of Anthropic's claude-agent-sdk-demos repository is the listener context method that asks Claude for structured data through a forced tool call. After the response arrives, it searches the content for a block of type `tool_use` and throws if there is none:

```typescript
const toolUse = response.content.find((block) => block.type === "tool_use");
if (!toolUse || toolUse.type !== "tool_use") {
  throw new Error("Agent did not return structured response");
}
```